**From compounds to trials, and from papers to figures**

Finding bioactive compounds in a chemical database, prioritizing targets with a drug target database and reviewing clinical trial data together make up one research sequence. Another moves from a paper search in a literature database, to full text via journal access, to figures made with scientific illustration. Anthropic's Bio-Research plugin names the first sequence Drug Discovery and the second Literature Review.